**Reducing history and reading the outcome in TypeScript (Claude Agent SDK)**

To summarize an existing conversation and learn how many tokens it held beforehand, use two calls. The first holds a normal exchange. The second continues it with `continue: true` and watches for the system message `compact_boundary`, and its prompt is the `/compact` command.

```typescript
import { query } from "@anthropic-ai/claude-agent-sdk";

try {
  for await (const message of query({
    prompt: "Explain what this project does",
    options: { maxTurns: 2 }
  })) {
    if (message.type === "result" && message.subtype === "success") {
      console.log(message.result);
    }
  }
} catch (error) {
  console.error(`Session ended with an error: ${error}`);
}

for await (const message of query({
  prompt: "/compact",
  options: { continue: true, maxTurns: 1 }
})) {
  if (message.type === "system" && message.subtype === "compact_boundary") {
    console.log(message.compact_metadata.pre_tokens, message.compact_metadata.trigger);
  }
}
```